**Finding the cheapest workable effort for simple Claude Code tasks**

*I run the same kind of simple job in Claude Code again and again. How do I work out how far I can cut the spend before quality suffers?*

Step the effort level down gradually. Effort tells the model how many resources to spend, and lowering it suits tasks you know are simple and shouldn't need much time or many turns, tool calls or document reads. Once you have run that type of task at the default level, try it one level lower and check whether you notice any difference in quality. If you don't, drop one more level and compare again. Continue one level at a time until you do see the quality change.